**Troubleshooting: thinking blocks are dropped or requests fail partway through a conversation**

*Applies to:* Claude API integrations on models with preserved thinking, such as Opus 5.5 and later or Claude Haiku 5.5. On these models a `thinking` block stays valid only while the conversation before it matches what was sent when the block was produced.

*Symptom:* A conversation works for several turns. Then earlier reasoning disappears (the `drop_block` outcome) or the request is rejected (the `error` outcome). The failure repeats on later requests.

*Why it repeats:* A single edit to an earlier turn invalidates all thinking blocks that follow it. Each later request that replays a stale block fails on that block again, so many failures can trace back to one edit. Look for the first turn at which the conversation broke.

*Check the message history.* Each of these rewrites earlier turns:

- truncating the transcript
- compacting it on the client
- trimming old tool results after they were first sent
- dropping media because of a size cap

*Check the prompt and tools.* A block's `signature` covers the `system` prompt and the set of `tools`. Rendering the system prompt again with different content breaks the match, and so does a tool list that gains entries when a plugin connects.

*Check for edits nobody intended.* A reminder added on one turn and removed on the next changes a message that was already sent. Converting messages into the app's own message types and back also counts when that round trip loses information.

*Check whether the model changed.* If the conversation switched models, a different test is in play. The API's model check determines whether the current model is able to read a block at all, separately from whether the history matches.